**Q:** Building a quarterly Claude usage summary. Daily buckets are tiny, so 90 of them in one request should be fine, right?

**A:** Not in a single response. With `bucket_width=1d`, the `/v1/organizations/usage_report/messages` endpoint has a default limit of 7 buckets and a maximum of 31. That sizing matches its intended use, weekly and monthly reports: 7 daily buckets make a week, and 31 cover the longest month. A quarter therefore takes several requests. Either query month by month, or paginate by sending the `next_page` value as the `page` parameter for as long as `has_more` is `true`.

This is the legacy Usage and Cost API for Claude Console organizations, called with an Admin API credential. If your summary is a new integration, use the Usage and Cost Analytics API, which is in beta.